Token spend in an AI code migration gathers in its loops, and that shapes which model should do which job. Reviewers, along with any agent that writes rules for other agents to follow, should get the largest model, while the high-volume fan-out of implementation work can go to smaller ones. Mike Krieger, for example, used Claude Sonnet when he fanned out 12 subagents for his main migration. Anthropic's July 2026 Claude Code migration guide states the practice as "Don't use the largest model for everything."